A catering-quote agent writes transcripts through a formatter that wraps lines at a fixed width and cuts overly long fields. The same stored text is later sent back to Claude Fable 5.1 as conversation history, and requests start failing.

If the formatter touches a `thinking` block's text, the replay contains a modified thinking block, which the Claude API rejects with its own 400 error. Thinking blocks need to be replayed verbatim, neither truncated nor re-wrapped.

Two neighbouring paths deserve the same inspection under preserved thinking, the check that binds each block's `signature` to its conversation. One is code that reorders thinking blocks: kept blocks must form a contiguous window of the original sequence, so a reorder is rejected. The other is a handler that retries a 400 by stripping the blocks without recording that it did so.